Claude Haiku 5.5 is the sole Haiku model that supports async tools in Claude Managed Agents, and Claude Opus 4.8 is the sole supported model from before the Claude 5 generation. Async tools, in beta, keep an agent working and responsive while tool calls are in progress. Either model can be used with the feature on every platform that offers it: the Claude API, Claude Models on Google Cloud (Anthropic managed), and Claude Platform on AWS.